**When a user message may hold only `tool_result` blocks**

`tool_result` blocks must be the sole content of the Claude API user message that returns tool results in two situations. The first is when Claude's turn also called a server tool that has no result yet. The second is when the turn used programmatic tool calling. Under either condition, extra text, such as words the user typed while Claude was working, cannot be added to that message. The application puts it in the next user message instead.